`page.drawText` and `page.drawRectangle` are drawing methods in pdf-lib, the JavaScript library for creating and modifying PDFs. `drawText` takes a string and an options object with `x`, `y`, `size`, `font` and `color`. `drawRectangle` takes `x`, `y`, `width`, `height` and `color`, and can serve as a header background. Colors come from `rgb()`. In this example from the PDF skill reference in anthropics/skills, `width` and `height` come from `page.getSize()` and `helveticaBold` is an embedded font:

```javascript
page.drawText('Invoice #12345', {
    x: 50,
    y: height - 50,
    size: 18,
    font: helveticaBold,
    color: rgb(0.2, 0.2, 0.8)
});

page.drawRectangle({
    x: 40,
    y: height - 100,
    width: width - 80,
    height: 30,
    color: rgb(0.9, 0.9, 0.9)
});
```